**`read_console` and `read_network` pick up where the last read ended**

`read_console` reports a tab's log, warning and error lines. `read_network` reports its requests with method, URL, status, MIME type and timing. Both belong to the browser use tool (`browser_toolset_20260801`) on the Claude API, and both are incremental: a call returns only what accumulated in that tab since the previous read, with one entry per line. Neither is offered to Claude until you set `enabled` to `true` for it in the toolset's `configs`.